The response check in Claude Tag, the product that puts Claude in a team's Slack channels (Team and Enterprise plans), confirms that Claude answers a mention after launch. If the channel wasn't selected at launch, add Claude to it first:

```text
/invite @Claude
```

Next, mention Claude with a request:

```text
@Claude summarize what this channel decided this week and list any open questions
```

The check passes when Claude replies in a thread under the message and the reply ends with a footer that names the model and carries a **Configure** link.